The `allowed_callers` field of a tool in the Claude Messages API can keep a slow tool usable with async tools. Set it to `["direct"]`, or omit it, and Claude calls the tool directly:

```json
"allowed_callers": ["direct"]
```

A direct call can be async. A call made by code that Claude wrote (programmatic tool calling) can't, and a running result for one returns the 400 error ``a `tool_result` for a call made by a program``. Either configuration of the field avoids that error.